The **Setup tokens** area of an MCP tunnel's page in claude.ai is where a Claude Enterprise Owner clicks **Create setup token** and enters a name. The resulting token, whose holder can add or revoke a certificate authority (CA) on the tunnel, expires after 1 day unless 7 days is selected under **Expires in**. It is shown once. The Owner skips this step when the engineer uses their own server certificate or their own CA, so the engineer says beforehand whether one is needed.